A release manager finds a security report in a teammate's repository and needs to know which version of the code it describes. He also wonders whether the teammate had unfinished edits lying around at the time.

The Claude Security plugin for Claude Code writes a revision stamp into each scan's `CLAUDE-SECURITY-<timestamp>/` directory. The file is named `CLAUDE-SECURITY-REVISION-<sha12>.json`. It records which commit was scanned, at what effort (how much work the scan did), the severity counts, and how thoroughly the run was verified.

His second question is answered by the filename itself. It carries `-dirty` when uncommitted changes were part of the scanned tree. The stamp exists so that a report is always tied to the code it describes.